**I normally add `aws:SourceAccount` and an IP allowlist whenever a service principal touches a KMS key. Same for the CMEK key on Claude Platform on AWS?**

Skip both here. For customer-managed encryption keys (CMEK) on Claude Platform on AWS, don't add `aws:SourceAccount` to the key policy, because the calls Anthropic makes to your key send only the source ARN. Don't use IP-based restrictions in the policy either.

The account scoping you're after comes from `aws:SourceArn`, whose value contains your account ID:

```json
"ArnLike": {
  "aws:SourceArn": "arn:aws:aws-external-anthropic:*:<AWS_ACCOUNT_ID>:workspace/*"
}
```

That condition stays on both statements for `aws-external-anthropic.amazonaws.com` and limits its access to workspaces in your organization's AWS account.